# The shape of `ClaudeAgentOptions` in the Python Agent SDK

`ClaudeAgentOptions` is the dataclass that configures Claude Code queries in the Python Agent SDK. Every field has a default, so `ClaudeAgentOptions()` with no arguments is valid, and a program names only what it wants to change. The fields are easier to remember in groups.

**Tools, prompt and permissions.** This group holds `tools`, `allowed_tools`, `disallowed_tools`, `system_prompt`, `mcp_servers`, `strict_mcp_config`, `permission_mode`, `permission_prompt_tool_name`, `can_use_tool`, `hooks`, `sandbox` and `ask_when_auto_mode_cannot_check`.

**Sessions.** The fields `continue_conversation`, `fork_session` and `enable_file_checkpointing` are booleans that start as `False`. The group also includes `resume`, `session_id`, `resume_session_at`, `resume_drops_turn` and `session_store`. Two more have concrete defaults: `session_store_flush` is `"batched"` and `load_timeout_ms` is `60_000`.

**Model and limits.** The fields `model`, `fallback_model`, `thinking`, `effort`, `max_turns`, `max_budget_usd`, `task_budget` and `output_format` default to `None`. The exception in this group is `betas`, which defaults to an empty list.

**Environment.** These fields are `cwd`, `cli_path`, `settings`, `add_dirs`, `env`, `extra_args` and `setting_sources`.

**Extensions.** The `agents` field is a dict whose values are `AgentDefinition` objects, `plugins` is a list, and `skills` accepts either a list of strings or the literal `"all"`.

**Boolean flags.** `include_partial_messages`, `include_hook_events`, `forward_subagent_text` and `verbatim_prompts` each default to `False`.

A typical configuration draws a field or two from several groups:

```python
from claude_agent_sdk import ClaudeAgentOptions

options = ClaudeAgentOptions(
    system_prompt="You are an expert Python developer",
    permission_mode="acceptEdits",
    max_turns=10,
    cwd="./project",
    skills="all",
    include_partial_messages=True,
)
```